**New to Claude Duet here. What happens if I ask it to order something before I've set up any way to pay?**

Claude Duet suggests connecting Link, Stripe's digital wallet, when you ask for something that needs a payment, so you don't have to know about the setup in advance. You can also connect it yourself: select your avatar in Claude Duet, select the option to connect payments, choose Link, then sign in to your Link account and approve access. After that, Claude Duet still can't pay until you approve the amount in the Link app. Link is limited to Claude Duet, a research preview for Pro and Max plans in the US, and needs a US payment method.